**Script-tag loading keeps the NPM call sequence**

Moving a Zoom Video SDK web app from the NPM package to a script tag leaves the order of calls as it was. The client is initialized with `await client.init('en-US', 'Global', { patchJsMedia: true })`. It then joins with `await client.join('topic', 'JWT', 'User')`, where the three strings stand in for a real session topic, token and display name. Next comes `stream = client.getMediaStream()`, and after that the same event listeners and media start as in the NPM code. This is how the CDN version of the Zoom plugin's session join example, in anthropics/knowledge-work-plugins, is written.